# Stop, undo or branch: choosing the right call in the Python Agent SDK

When a Claude Code session run through the Python Agent SDK heads somewhere you did not intend, four calls can change its course. Three are async methods on `ClaudeSDKClient`, the class that holds a conversation open across exchanges. The fourth is a plain synchronous function.

**You want to interrupt Claude.** Use `await client.interrupt()`. It takes no arguments and sends an interrupt signal, on the condition that the client is in streaming mode.

**One background task should end.** Use `await client.stop_task(task_id)`, which targets a single running background task by its ID. Afterward, a `TaskNotificationMessage` whose status is `"stopped"` arrives in the message stream.

**The files should go back to an earlier state.** Use `await client.rewind_files(user_message_id)`. It restores files to how they were at the user message you name, and it is available only with `enable_file_checkpointing=True`.

**The conversation should go another way, with the original preserved.** Use `fork_session()`. It takes a `session_id` plus optional `directory`, `up_to_message_id` and `title` arguments, copies the transcript into a new session, and leaves the first session untouched. With no `directory`, it searches every project directory. Continue the copy by resuming it:

```python
from claude_agent_sdk import ClaudeAgentOptions, fork_session, list_sessions

sessions = list_sessions(directory="/path/to/project", limit=1)
if sessions:
    forked = fork_session(sessions[0].session_id, title="Try the OAuth approach")
    options = ClaudeAgentOptions(resume=forked.session_id)
```

Here `forked` is a `ForkSessionResult`, and its `session_id` is the UUID of the new session.

**You need both a branch and earlier files.** Plan around a limit: a fork does not inherit the file checkpoints of the session it came from. Rewinding the fork to a checkpoint taken before the fork existed is not possible.